An export job that already collects chats, files, and projects for a Claude Enterprise organization holds all the access it needs for Cowork and Claude Code transcripts too. Nobody has to issue another key, add a scope, change a setting, or update the client before listing sessions across the organization. The job's existing Compliance Access Key, scoped `read:compliance_user_data`, also authenticates the Compliance API session endpoints.